Linking too early is the error to avoid when you set up a fresh Google Cloud project for customers who aren't eligible for zero data retention (ZDR) but use Claude models covered by your terms. Request that your Anthropic account team keep ZDR off the project, wait for their confirmation, and only then link it in the Verification Portal. The project also has to satisfy its models' 30-day data retention requirement. These steps apply on Claude Models on Google Cloud (Google managed).